**I'm writing a parser for the List Project Tag Keys response in the Claude Enterprise Admin API. What shape should I expect, and do I get everything in one go?**

This beta request returns your organization's active tag keys (reporting categories such as `cost_code`), with the newest first. One response holds at most 20 unless you request more. The top level has a `data` array and a `next_page` field:

```json
{
  "data": [
    {
      "type": "project_tag_key",
      "id": "tkey_011CApj74oBi3YEPAowfXi4W",
      "key": "cost_code",
      "allow_any_value": false,
      "created_at": "2026-11-06T18:02:00Z",
      "archived_at": null
    }
  ],
  "next_page": null
}
```

Every object carries those six fields: `type`, `id`, `key`, `allow_any_value`, `created_at` and `archived_at`.